**How a memory-enabled session unfolds**

Claude's memory tool (`memory_20250818`) gives Claude a file-based store under the `/memories` directory. Because the implementation is client-side, Claude requests an operation and the application performs it. A single user question can therefore involve several API calls. In the Claude Cookbook notebook on memory and context management, written in Python, a helper named `run_conversation_loop()` in `demo_helpers.py` manages that cycle. It sends the request with the memory tool turned on, executes whatever memory operations come back, and goes around again. Once Claude stops using tools, the loop ends and returns the final response.

The notebook's first example, Basic Memory Usage, puts the loop to work on `memory_demo/sample_code/web_scraper_v1.py`. That file is a multi-threaded web scraper whose race condition makes the number of results inconsistent between runs. The purpose of this Session 1 review is to show Claude saving information that it can refer to later.

The recorded run with Claude Sonnet 4.6 illustrates the cycle. Claude began by looking at its memory with `view /memories`, and the directory came back empty. Its next step was a `create` command that produced `/memories/review.md`. The code review itself arrived on the third turn, after both tool calls had been executed.

The directory was empty because the notebook had just called `memory.clear_all_memory()` on its `MemoryToolHandler`, the object that carries out memory operations. Removing all memory files keeps results consistent when the demo is run repeatedly. Production applications need more caution, since a full clear permanently discards learned patterns. Selective deletion and project-specific memory directories are the options to consider instead.